**Q: I'm new to this. What do I have to fill in before the Anthropic Terraform provider works with Claude Platform on AWS or with Google Cloud?**

A: Both platforms use your cloud credentials, and both need `workspace_id`, the `wrkspc_...` ID of a workspace that already exists. With `platform = "aws"`, you must also set `aws_region` and `aws_account_id`. With `platform = "google_cloud"`, which selects Claude Models on Google Cloud (Anthropic managed), `google_cloud_project` is required, while `google_cloud_location` is optional and defaults to `global`.

```terraform
provider "anthropic" {
  platform       = "aws"
  aws_region     = "us-east-1"
  aws_account_id = "123456789012"
  workspace_id   = "wrkspc_01..."
}
```

```terraform
provider "anthropic" {
  platform             = "google_cloud"
  google_cloud_project = "my-project"
  workspace_id         = "wrkspc_01..."
}
```